**Tidying up config: `CMA_PG_USER` looks like an optional default I can delete from the self-hosted Claude Managed Agents `.env`. What do these five variables actually do?**

Leave it in, because the Docker Compose stack doesn't start without `CMA_PG_USER`. The five variables are:

- `CMA_PG_USER`: the name of the PostgreSQL database's role (`cma_server` in the quickstart).
- `CMA_PG_PASSWORD`: the database password.
- `ANTHROPIC_API_KEY`: your Claude API key, which the server uses for model calls.
- `CMA_SERVER__API_KEY`: the server API key, which your applications send when they call your self-hosted server.
- `CMA_STORE__CREDENTIALS_ENCRYPTION_KEY`: the key that encrypts the server's stored secrets.

The two API keys point in different directions. One authenticates your server to the Claude API, and the other authenticates your applications to your server. The last two variable names contain a double underscore.